**When splitting my Agent Skill's trigger queries into train and validation sets, can I just take the first 12 and last 8? And should I reshuffle each round?**

Shuffle randomly rather than cutting by position, and do it once. Each set needs a proportional mix of should-trigger and should-not-trigger queries, so make sure all the positives do not land in one set by accident. After splitting, keep the split fixed across iterations; otherwise the results of one round are not comparable with the next.

The train set guides your revisions to the description, while the validation set checks that they generalize. A convenient arrangement is two files, `train_queries.json` and `validation_queries.json`, with your eval script run against each one separately.